A market research firm has agents that build spreadsheets in their `/workspace` directories, running on self-hosted Claude Managed Agents on Kubernetes. To keep downtime short during a rollback, the operator wants to rename the restored database into place while the rest of the deployment is still up. He plans to copy the newest spreadsheets out afterward.

That shortcut risks the files he wants to keep. If components are running during the database swap, sessions created since the backup can lose their files before they are copied.

Stop everything first, in this order. Begin with the dispatcher, the component that manages sandboxes, and end the sandbox pods, repeating this for each environment's namespace. Next, stop the servers. Only after both steps should you rename the current database to `<database>_upgraded` and give `<database>_restored` the original name.